**Q: So I've got this tiny pre-2026-07-28 MCP server over HTTP that can only handle one request at a time. Any way to poke at it with the MCP Inspector anyway?**

Turn on **Suppress Notification Stream** in **Server Settings**. Normally a legacy Streamable HTTP connection opens a standalone `GET` stream after `initialize`, used for notifications that belong to no request. The option makes the Inspector skip that stream, which lets you inspect a server that cannot serve a second concurrent request.

The setting is legacy-only. If you later move the server to the 2026-07-28 revision and connect on the modern era, it no longer applies, because modern connections never open that `GET` stream in the first place.